**Reading a console trace line by line**

A Python SDK program creates a Claude Managed Agents (beta) agent on `claude-opus-5-6`, starts a session (a running instance of that agent in an environment), opens the event stream and sends one `user.message` event. The message asks for a script that saves the first 20 Fibonacci numbers to `fibonacci.txt`. The program prints message text, tool names and a closing line, and its output resembles this:

```text
I'll create a Python script that generates the first 20 Fibonacci numbers and saves them to a file.
[Using tool: write]
[Using tool: bash]
The script ran successfully. Let me verify the output file.
[Using tool: bash]
fibonacci.txt contains the first 20 Fibonacci numbers (0 through 4181).

Agent finished.
```

Five platform stages lie behind these lines.

1. *Provisioning.* The user event causes a sandbox to be provisioned.
2. *Agent loop.* The program named no tool in its request. The platform runs the loop, and `claude-opus-5-6` picks `write` and `bash` from what the message asks for.
3. *Tool execution.* The file write and both bash calls run in the sandbox.
4. *Streaming.* Sentences arrive in `agent.message` events and each bracketed line reflects an `agent.tool_use` event. They reach the program in real time, as the work proceeds.
5. *Idle.* The program prints "Agent finished." itself when it receives `session.status_idle`, the event the agent emits when no work remains.

In this run a developer starts the work by launching the program. An agent that should run repeatedly at set times can use a scheduled deployment, which runs a Managed Agents agent on a recurring cron schedule.